**What feeds what: the dependency chain of a manual MCP tunnel install**

Installing MCP tunnels on Claude Platform (research preview) with the Helm chart and no programmatic access is a sequence in which later steps consume the output of earlier ones. Seeing those links makes the order easy to remember.

**The Console comes first.** Creating the tunnel in the Claude Console yields a token and a domain. The domain appears in the server certificate, so certificates come second.

**The CA precedes its registration.** You generate the CA and the server certificate, then register `data/ca.crt` in the Console. To make the CA meet the certificate requirements whatever the distro's `openssl.cnf` says, `openssl req -x509` receives three explicit flags:

```bash
-addext "basicConstraints=critical,CA:TRUE"
-addext "keyUsage=critical,keyCertSign,cRLSign"
-addext "subjectKeyIdentifier=hash"
```

**Token and certificate become two Secrets.** One Kubernetes Secret carries the key `tunnel-token`, and the other carries `tls.crt` and `tls.key`. Those key names are fixed by the chart.

**The Secret names feed `values.yaml`.** After fetching the default values, you point `external.tunnelTokenSecretName` and `external.serverCertSecretName` at whatever you called the two Secrets. The domain from the tunnel's detail page is used a second time here, as `gateway.config.tunnel_domain`, which is required when `setup.enabled` is false. This link is absent in the other mode: when `setup.enabled` is true, the chart takes the domain from the Secret and passes it to the proxy as a `-tunnel-domain` flag.

**The values feed the last two commands.** `helm template` turns them into manifests that you review, and `helm install` then deploys the release.